`_meta` is a property/parameter in the Model Context Protocol (MCP) 2026-07-28 through which clients and servers attach additional metadata to their interactions. Some key names inside it are reserved by MCP for protocol-level metadata, and implementations MUST NOT make assumptions about the values at those keys. In a client request, `_meta` sits inside `params`:

```json
{
  "jsonrpc": "2.0",
  "id": 2,
  "method": "tools/call",
  "params": {
    "name": "get_weather",
    "arguments": {
      "location": "New York"
    },
    "_meta": {
      "io.modelcontextprotocol/protocolVersion": "2026-07-28",
      "io.modelcontextprotocol/clientCapabilities": {}
    }
  }
}
```